# Design note: how long Claude Code's request changes last after a rejection

After an upstream rejection, Claude Code often keeps the adjusted request shape for later traffic. Anyone monitoring an LLM gateway should expect different lifetimes for different adjustments.

| Trigger | Adjustment in the retry | Lifetime |
| :- | :- | :- |
| A `400` says `thinking.type` `enabled` or `adaptive` isn't supported | Switches to the other type, keeps the `thinking` field, retries once | Requests to that model, until Claude Code exits |
| The upstream rejects a `role: "system"` entry in `messages` | Moves the system text into user messages, retries once | After a successful retry, that conversation until `/clear` or compaction |
| The upstream rejects only the `cache_control` marker on a mid-conversation system message | Keeps the system messages, moves the marker to the last non-system entry in `messages`, retries once | Until Claude Code exits |
| The upstream rejects a thinking signature | Removes earlier thinking blocks and retries | Every later request |

Before v2.1.121 the first row's retry did not exist, and `thinking.type.enabled is not supported` reached the developer. The last row includes a `400` saying the block is `bound to a different conversation`, and it affects only earlier blocks: new responses still include thinking.

A separate path covers a `400` or `422` that Claude Code doesn't recognize, on a request with earlier `thinking` or `redacted_thinking` blocks. Claude Code can retry unchanged, then without the blocks. The retry that succeeds sets the later shape. An accepted first retry means subsequent requests still carry the blocks. A rejected first retry followed by an accepted second means subsequent requests omit them.